**Q: Only want expired keys from the org key list. How?**

Add `status=expired` to the request. The Claude API's List API Keys endpoint, `GET /v1/organizations/api_keys`, has an optional `status` query parameter that filters by API key status:

```bash
curl "https://api.anthropic.com/v1/organizations/api_keys?status=expired" \
    -H 'anthropic-version: 2026-10-21' \
    -H "Authorization: Bearer $ANTHROPIC_API_KEY"
```

Four values are allowed: `"active"`, `"archived"`, `"expired"` and `"inactive"`. Archived, expired and inactive are three separate values, so `status=inactive` is not the same filter as `status=expired`. The parameter is defined as one of those four values rather than an array, unlike `key_types[]` and `principal_ids[]` on the same endpoint.